# The report-pack Skill in Anthropic's Small Business Plugin

Anthropic's Small Business plugin, published in the anthropics/knowledge-work-plugins GitHub repository, includes a skill called report-pack, defined in the file small-business/skills/report-pack/SKILL.md. Its job is to deliver a business owner's custom recurring report pack on a set cadence. The owner defines the pack once, and it then arrives on schedule without the owner being asked again.

The skill starts from a premise about owners: they already have the report they want in their head, and what they lack is having it show up on Monday without their chasing it. To close that gap, report-pack chains two other skills from the same plugin. The first, `report-builder`, produces the pack itself. The second, `business-pulse`, wraps the pack in a snapshot of the business so that the numbers have context.

Responsibility is divided strictly. In Step 1, Claude invokes `report-builder`, which owns the spec, the data pull, the math and the workbook, and report-pack instructs Claude not to rebuild any of that. What goes into `report-builder` is either the owner's description of the pack or the name of a saved one. Three things come out: a chat summary, an XLSX workbook and a saved definition.

The data requirement is small. Any single connected data source is enough, and the skill can also run entirely from an uploaded CSV or XLSX file.

The skill is meant for owners who ask for their report pack or their weekly or monthly numbers, or who use phrases such as these:

- "send me the usual report"
- "run my report pack"
- "set this up to come every Monday"
- "I want these numbers on a schedule"